**Q: Where in the terminal MCP Inspector do I check a server's version and settings? And will my auth header be printed on screen?**

Press `i` to open the Info tab of the MCP Inspector TUI. It shows the server configuration with credential headers and URL query tokens masked, so those values are hidden there. The tab also lists the server's name, version and instructions, along with the roots the client advertises, which you can edit by pressing `e`.

When you are connected to an HTTP or SSE server, the Info tab additionally displays the server's Server Card. You see the card's source, the trust of each `extensionsInfo` entry, and every difference between the card and the live connection.